# How to Close Out an Early Reachability Audit

The Early Reachability Audit, stage 2 of the attack-surface-analysis skill in the Claude Security plugin for Claude Code, ends with a completion checklist. These steps cover its evidence, measurement and delivery items.

1. **Record the reference points.** Note the authentication boundary locations and the implemented state machine with file:line. For every required ordering, meaning the order in which messages are permitted, record its spec section, remembered quote or intent source, and label it spec-verified, spec-recalled, code-reconstructed or unconstrained.
2. **Check the traces.** The comparison spans every message type, every state and every configuration, yet each claim needs a recorded trace. Confirm that each inventory item is traced from a named entry point. List unproven items separately and leave them out of all counts.
3. **Validate the findings.** A clean agent, which receives a claim and its coordinates but never the auditor's trace or notes, must confirm every finding. Refuted and unresolved items are recorded apart and excluded from all counts.
4. **Measure.** Report entry points; lines of code (LoC) before each boundary, both absolute and as % of core, with "core" defined; items per boundary and intent class; state-ordering findings by shape; and unintended-early and boundary-bookkeeping findings by boundary.
5. **Write the files.** Produce `findings/`, `inventory.md` and `handoff.md` in the layout that `SKILL.md` gives, on local disk only. Record the pin from the starting instructions with the results.
6. **Deliver.** Give the report as the final message, and confirm that no network access occurred and that nothing was published, reported or sent to anyone on the user's behalf.